**Q: I'm new to product management and have been asked to add market trends to a competitor write-up. Where does the competitive-brief skill suggest looking?**

Seven places are listed in the competitive-brief skill of Anthropic's product-management plugin:

1. Industry analyst reports from Gartner, Forrester and IDC, for market sizing and trends.
2. Venture capital, meaning what VCs are funding and their investment themes.
3. Conference themes, including the topics that draw the biggest audiences.
4. Technology shifts, such as new platforms, APIs or capabilities that enable new product categories.
5. Regulatory changes that create requirements or opportunities.
6. Customer behavior changes, for example mobile-first, AI-assisted or privacy-conscious expectations.
7. Talent movement, meaning where top people are going and which skills are in demand.